**`request blocked: federated connections work only in agent sessions`**

An HTTP 403 whose reason starts with this text means the request came from a personal session, such as a direct message with `@Claude`. A personal session runs under a person's own account. Federated connections in Claude Tag, including Google Cloud identity connections, work only in agent sessions such as a Slack channel. Test again from a new thread in a Slack channel where the connection applies.